**Q: I'm new to this. When the small-business plugin builds a report from QuickBooks, which QuickBooks report does each kind of number come from?**

The report-builder skill in Anthropic's small-business plugin keeps a mapping of metric families to QuickBooks reports. Among its entries:

- Revenue by location or class comes from the Profit and Loss (P&L) report with a class or location split.
- Cash position comes from the balance sheet.
- Sales by product comes from the sales by product summary.
- Payroll expense comes from the payroll lines of the P&L.
- Accounts receivable (AR) aging comes from the AR aging summary.

The last entry has a condition attached. The AR aging summary is always constrained, meaning that Claude passes narrowing arguments on every call, because an unconstrained aging call overflows the tool output limit.